**Returning text, images and binary data to Claude**

A developer who wants Claude to receive an image back from a call can send it as an image-based tool result, and plain output can go as a text tool result. Content offered as a resource may be either text or binary. Tools and resources are two of the three things that a Model Context Protocol (MCP) server can make available to Claude, and the third is prompts.